The runbook at a malware-analysis company says that anything from Anthropic can wait up to a week. A new security lead then learns that the company confirmed the program requirements when it accepted the terms for Enterprise Frontier Safeguards (beta), the offering in which your own team reviews reports of potential misuse called Safety Cases.

That confirmation sets two time limits. The company responds to Anthropic's alerts within 48 hours and reports back within 7 days. One more duty depends on how it joined: if the company applied in the Verification Portal, its security contact also has to be reachable 24/7 for these alerts.

The lead should put the 48-hour limit in the runbook and check whether the company applied through the Verification Portal. Companies that didn't confirm the program requirements aren't asked for 24/7 coverage.